A scheduled task is what Claude sets up to supply content such as a morning digest to a Home Screen widget it makes for iPhone or iPad. Each run of the task counts toward the plan's usage limits. Once those limits are passed, runs use usage credits if the person has them turned on. Widgets made in a chat with Claude for iOS are in beta on the Pro, Max, and Ultra plans.